Should the suffix be `Id` or `ID`? For workspace creation under Enterprise Frontier Safeguards on Claude Platform, the answer depends on the SDK language. A PHP developer linking a workspace to a customer writes the suffix in full capitals, giving `userProfileID` and `externalKeyID`. A Java developer ends with a lowercase d, giving `userProfileId` and `externalKeyId`. The bucket fields have no such split, since both languages name them `safeguardsStorage` and `transcriptsStorage`.